Claude Managed Agents is a beta feature of Claude Platform, and its beta header is `managed-agents-2026-04-01`. Four platforms offer it, each with beta status: the Claude API, Amazon Bedrock, Claude Platform on AWS, and Claude Models on Google Cloud (Anthropic managed). Agents do their work in sessions, which are stateful resources whose transcripts persist until you delete them.